**Recognizing a returning person with a 255-character key**

To recognize someone who comes back through signing in with Claude (in beta), an app needs an identifier that stays stable between visits. A storage column for it should fit 255 ASCII characters and compare with case sensitivity, and no code should pick the value apart. It won't match records in a second app, not even one from the same developer, because every OAuth app receives its own identifier for a given Claude account. This pairwise value is the ID token's `sub` claim.